A records clerk at a small insurance brokerage has a folder of awkward files. One asks for a password, another refuses to open, and a third is a photographed form that yields no text when she copies from it. She wants to know whether one document covers all three problems.

The advanced reference of Anthropic's PDF skill, skills/pdf/REFERENCE.md in the anthropics/skills GitHub repository, has a part titled "Troubleshooting Common Issues" that addresses exactly these cases: encrypted PDFs, corrupted PDFs, and text extraction issues with scanned PDFs. A skill is a folder of instructions, scripts and resources that Claude loads dynamically for a specialized task.

Each problem gets its own tool. The Python library pypdf decrypts password-protected files, the qpdf command-line tool checks and repairs damaged ones, and OCR (optical character recognition) with pdf2image and pytesseract serves as the fallback for scans.